**We're moving a workspace to a new storage bucket this week and have a couple of open Safety Cases. Does the order matter?**

It does: finish the cases first. In Enterprise Frontier Safeguards (beta), a Safety Case is Anthropic's request that you investigate a set of messages, and you can answer by writing a response file to your Case bucket. Before changing or removing a workspace's safety data bucket or its Case bucket, take these steps:

1. Respond to each of the workspace's open Safety Cases.
2. Wait until they close, which shows as `status.type` set to `closed` in the Safety Case file.
3. Change or remove the bucket.

If you switch or remove the bucket first, Anthropic might not read your response file. Anthropic checks for responses on a schedule, so allow a day.